**What do I actually have to run for an MCP tunnel on Claude Platform? Can I run more than one copy?**

Two containers, together called the tunnel stack, run inside your network to attach to a tunnel. The first is the proxy, Anthropic's component that routes each request to one of your MCP servers. The second is cloudflared, Cloudflare's open-source connector that makes the outbound connection.

One stack serves exactly one tunnel. For availability, you can replicate that stack across hosts. You may also see it called "the stack", "the MCP tunnel stack" or "the tunnel deployment". MCP tunnels are in research preview, so access has to be requested first.